The platform team at a hotel chain runs a Claude Enterprise MCP tunnel for its booking tools on three Linux hosts with Docker Compose. The install lost its stored certificate authority (CA), setup added a replacement, and an engineer asks which machine to log in to and what tooling to bring.

Switching to a CA that setup added uses OpenSSL 3. On Docker Compose, the work happens on the first host, and the added hosts receive a copy of the new certificate afterward. Running setup on an added host can add a second CA to the tunnel and replace that host's certificate. Had the team deployed with Helm, the switch would happen in the cluster.

For a research preview tunnel in claude.ai, the procedure requires release 3.0.0 or later.